Hana maintains a repository and is reviewing a pull request. Among the changes is a one-line edit to what looks like a plain settings file, and she usually approves those without reading closely.

The file is `.mcp.json`, and it deserves the same careful review as code. Claude Code uses it for project scope, where MCP servers (programs that give Claude tools) are shared with everyone who clones the repository. Each entry holds a command that Claude Code runs on a teammate's computer when a session starts, in fields like these:

```json
"command": "uvx",
"args": ["--from", "mcp[cli]==2.4.0", "mcp", "run", "path/to/server.py"]
```

Changing those fields changes what runs on Hana's machine and everyone else's. Claude Code asks a teammate to approve a repository's MCP server the first time they start an interactive session there, but `claude -p` with a single prompt skips that approval and starts project servers right away.